Transcripts from a database-migration agent on Claude Opus 4.7 show it changing schemas without asking for the review that would have caught its mistakes. It has the beta advisor tool, through which this executor model can consult an advisor model.

For an Opus executor observed under-calling, Anthropic provides a two-paragraph checkpoint to add to the system prompt:

```text
Call advisor for design, architecture, and risk questions where you won't touch a file. If your response would be analysis or a recommendation with no other tool calls, call advisor first. That judgment call is exactly where a second opinion is highest-value. (This does not apply to simple factual lookups or arithmetic; those you answer directly.)

Hard rule: your first write_file, edit_file, or state-changing bash call on a task must be preceded by an advisor call in the same or an earlier turn. Read-only orientation commands (ls, cat, grep, find) are not state-changing. This is a checkpoint, not a difficulty judgment. It applies to one-line edits too.
```